**Q: I keep getting `403 accessDenied` from BigQuery even though I know I've been granted access to the tables I'm querying. What am I missing?**

Two projects may be involved, and you might have permission on only one of them. The project in the request URL, the `{p}` in `/projects/{p}/jobs`, is the billing project: it pays for the query, and the permission `bigquery.jobs.create` is needed there. The data can live in a different project, which the SQL reaches through fully-qualified table names.

The bigquery-api skill in Anthropic's `claude-tag-plugins` repository notes that `403 accessDenied` often means you have permission on one of these projects but not the other. Since you already have access to the data, check `bigquery.jobs.create` on the project named in the URL.